**`SHARING_START` and `SHARING_STOP`**

`SHARING_START` and `SHARING_STOP` are the screen share events of Zoom RTMS. The first is received when a participant starts sharing a screen, and the second when a participant stops. A client has to subscribe in order to receive them. The Zoom plugin's RTMS webhooks reference lists the pair under the heading "Screen Share Events (via msg_type 5)", meaning that they come by way of msg_type 5.